Building out a multi-module application can outlast a single context window. Claude's latest models, for example Claude 4.6 and later, cope by tackling a handful of items at a time, recording where the work stands, and resuming in a new, empty window. They keep their bearings across the extended session because they don't take on the whole job in one pass. This is long-horizon reasoning with state tracking, and it especially emerges when a task runs over several context windows or iterations.